# Refactoring a Claude Streaming Helper in Three Commits (TypeScript SDK)

A terminal tool had a helper that streamed a reply from Claude Opus 5.6, displayed it, and returned the result. The helper was simplified in three small commits.

**Commit 1: subscribe to `text`.** The original code picked text out of the event stream by hand:

```typescript
for await (const event of stream) {
  if (
    event.type === "content_block_delta" &&
    event.delta.type === "text_delta"
  ) {
    show(event.delta.text);
  }
}
```

That filter is valid, but it takes more work than necessary. The stream's `text` event passes only the delta string, meaning the newly arrived fragment of text, so both type checks disappear.

**Commit 2: flush each fragment.** The `show` function collected fragments and printed them later. It was replaced with `process.stdout.write()`, the recommended call for streamed output, which should always be flushed so that it is displayed immediately.

**Commit 3: delete the hand-made promise.** To return a result, the helper had wrapped the stream's `.on()` listeners in `new Promise()` and decided for itself when to resolve or reject. This is an anti-pattern in the SDK. `finalMessage()` deals internally with completion, errors and aborts, so the wrapper was removed in its favor.

The finished helper:

```typescript
import Anthropic from "@anthropic-ai/sdk";

const client = new Anthropic();

async function ask(question: string): Promise<Anthropic.Message> {
  const stream = client.messages.stream({
    model: "claude-opus-5-6",
    max_tokens: 64000,
    messages: [{ role: "user", content: question }],
  });

  stream.on("text", (delta) => process.stdout.write(delta));

  return await stream.finalMessage();
}
```

One request now feeds two consumers. The person at the terminal sees each delta through `stream.on("text", ...)`, and the calling code gets the complete `Anthropic.Message` object from `finalMessage()`.